**Q: My Python application, not just Claude, needs a tool's output as structured data. How do I get it to show up in `tool_use_result`?**

An `@tool` handler can't do this, because the Python Claude Agent SDK's decorator forwards only `content` and `is_error`. For your application to read structured data from the `tool_use_result` field, the tool has to return `structuredContent`, the optional JSON object on a tool result, from one of two kinds of MCP server:

- **Standalone server:** run a separate MCP server and connect to it.
- **In-process server:** create an `mcp.server.Server` object and pass it in an `McpSdkServerConfig`. This route requires Python Agent SDK 0.2.140 or later.

With either server, a successful call that returns non-empty `structuredContent` also changes what Claude gets: the JSON takes the place of any text blocks.